**Using a closing XML tag as a stop sequence for an LLM judge (Claude Cookbook)**

The judge's reply in the Claude Cookbook guide on retrieval augmented generation (RAG) is requested as XML wrapped in `<evaluation>` tags, and the closing tag `</evaluation>` doubles as the stop sequence for the request. Claude Sonnet 5.5 does the grading, under the model ID `claude-sonnet-5-5`, with a `max_tokens` value of 1500 and one user message containing the prompt. The tag is passed through the `stop_sequences` parameter of `client.messages.create` in the `anthropic` Python library:

```python
client.messages.create(model="claude-sonnet-5-5", max_tokens=1500, messages=[{"role": "user", "content": prompt}], stop_sequences=["</evaluation>"])
```